Suppose a Claude for Manufacturing report has a headline giving nine maintenance records for machine HAAS-VF4-02. The figures block, which is the table of computed values placed ahead of the prose, must then hold a row with the value 9. The same match is required for numbers in narrative text and in tables, and any number lacking a row counts as a defect. Anthropic's plugin sets this out in its computed-figures rule under the heading "The prose quotes the block."